**Remote Control: archiving a working session**

Remote Control in Claude Code changed how archiving behaves in version 2.1.334, released on December 1, 2026. Choosing to archive a session from its menu while that session is working and connected brings up a question first. The question warns that the session may keep running on your computer.